**Q: I'm running long-lived agents with the TypeScript Claude Agent SDK. Can I get the `claude` processes going before users show up? One catch is that I sometimes don't know which folder a session will use until the request comes in.**

Yes. The TypeScript Agent SDK has two calls for pre-warming, which means getting the `claude` CLI subprocesses ready ahead of incoming traffic in a long-running container.

Call `startup()` for the ordinary case of warming subprocesses before requests arrive. Your catch is the situation that the second call covers: when a session's working directory isn't known until its first request arrives, pre-warm with `prewarm()` instead of `startup()`.

The deciding question is when you learn the working directory. Known in advance points to `startup()`, and learned from the first request points to `prewarm()`.